Organizations that report against SOC 2 and ISO 27001 were told by Anthropic that its security advice lines up directly with controls they already track. Anthropic acknowledged that much of the advice is established security consensus, and said it set priorities by its experience of which controls have held and which have degraded. This framing introduces the recommendations in Anthropic's post "Preparing your security program for AI-accelerated offense."